2,048 bits is the smallest RSA key that the certificate authority (CA) of an MCP tunnel in Claude Enterprise can have: a CA at that size or above meets the key rule, and a smaller one doesn't. RSA is a choice for the CA under only one of the two options, and ECDSA is allowed there as well. That option is **Your own server certificate**; an RSA-keyed CA doesn't qualify under **Your own CA**.